An architect named Olu is sketching a Model Context Protocol (MCP) integration for a travel agency. He searches for a standalone protocol feature that sends users to a browser and, finding none, starts designing a custom message.

The feature he wants sits inside elicitation, MCP's mechanism for requesting information from users, as URL mode. The authors of SEP-1036 (created 2025-07-22) considered a separate out-of-band mechanism and extended elicitation instead, for three reasons. Both mechanisms serve the same purpose of gathering information from users. Two similar but separate mechanisms would be confusing and error-prone. The `mode` parameter cleanly separates the two interaction patterns.

Olu drops his custom message and uses `elicitation/create`, with `mode: "form"` for in-band structured data and `mode: "url"` for steps that must bypass the client. SEP-1036 preserves the design as accepted, and the current MCP specification holds the authoritative requirements.